Hamid notices that one vendor's inventory server returns -32005 when it seems busy. He plans to make his client retry whenever any server sends that number, and to use -32010 for a new failure in his own server.

Both plans conflict with the Model Context Protocol (MCP), specification version 2026-07-28. Error codes `-32000` to `-32019` form the legacy sub-range, allocated by implementations before the current policy was introduced. New codes MUST NOT be allocated there, and new implementations SHOULD NOT use codes from it at all. Receivers MUST NOT assume any specific meaning for these codes. The one exception is `-32002`, resource not found in 2025-11-25 and earlier.

Hamid therefore drops the retry rule tied to `-32005`. For his own new failure he picks an integer outside `-32768` to `-32000`, which is where application-defined errors SHOULD be allocated.